**`CitationCharLocation`**

`CitationCharLocation` is the kind of object Claude's citations feature returns for plain text documents, for example on Google Cloud's Vertex AI. It replaces the page locations given for PDFs and provides character positions within the text. Using those positions, an application can highlight the exact sentences or paragraphs that Claude referenced in its response.